About 15-20 words, in one or two sentences, is the target length for a notebook's description in the Claude Cookbooks `registry.yaml`, and the text should center on what a user will learn or build. A notebook's title has two permitted origins: its first heading, or a new title that is concise but descriptive, with existing entries as examples. Claude receives both rules from the `add-registry` command in `.claude/commands/add-registry.md`.